Credential leaks in production AI workflows are the problem that one financial data vendor says it eliminates by dropping static API keys. Its machine authentication relies on tokens that are short-lived and limited in scope, and it is built on OAuth 2.0 (PKCE) combined with signed software statements. The claim comes from viaNexus and concerns viaNexus vAST, its listing in the Claude marketplace.